**Q: Where does Claude for Manufacturing onboarding look first to see whether my system has an MCP server, and what does it tell me if it finds one?**

The first check in the `onboarding` skill's connector options step is the registry, a file of known systems kept in the `custom-connector` skill at `reference/known-systems.md`. The step looks up your system's row there.

If the row sits under the heading "Vendor-published MCP — add via custom-connector", the step instructs Claude to do four things:

- say that a vendor-published MCP exists
- give its address as the row states it
- name `custom-connector` as the route
- quote the row's notes and add nothing to them

In the step's example output, Limble CMMS is reported this way, as "Vendor-published MCP (registry)" with the route `custom-connector`.